At a software-as-a-service company, platform engineer Aisha limits request rates per customer by reading a tenant header at the gateway, without opening the body. A colleague asks what stops someone from putting one tenant in the header and another in the payload.

SEP-2243, the Model Context Protocol (MCP) proposal created 2026-02-04 for headers on the Streamable HTTP transport, addresses this. An intermediary that enforces policy from mirrored headers, such as routing or rate-limiting by tenant, SHOULD verify that the `MCP-Protocol-Version` header indicates a version requiring header–body validation. That validation is the server's check that headers match the body. If the version is older, or the header is absent, the intermediary SHOULD reject the request instead of trusting unvalidated values.

Aisha adds the version check ahead of her rate-limit rule. The SEP is Final and kept for the record, so she takes authoritative requirements from the current MCP specification.